Section 11 (References) of a protocol drafted with Anthropic's clinical trial protocol skill, from the `anthropics/life-sciences` repository, is divided into six categories labeled A through F. Category A holds 5-10 FDA guidance documents, and B holds 10-20 similar clinical trials. Category C covers 5-10 device-specific references and applies only if the intervention is a device. D contains 10-20 items of background literature, E contains 2-5 pieces of intervention documentation, and F lists 5-10 regulatory references.